An unchanged copy of a refused request is not always the right thing to send to the next model on Claude Platform. Consider a request that set `speed: "fast"` for fast mode. An application that writes its own retry deletes `speed` to run at standard speed, and keeps the field only where it has fast mode on the new model, with any beta that it needs. The model receiving such an adjusted request is called the fallback model.